**Q: We use Claude Platform on AWS. I assumed I'd keep sending vault credential updates to api.anthropic.com. Is that right?**

It isn't. On Claude Platform on AWS, the beta Update a Credential call goes to a different host, one that includes your AWS region:

```
https://aws-external-anthropic.$AWS_REGION.api.aws/v1/vaults/$VAULT_ID/credentials/$CREDENTIAL_ID
```

`$AWS_REGION` sits inside the host name, between `aws-external-anthropic` and `api.aws`. The path after the host, `/v1/vaults/{vault_id}/credentials/{credential_id}`, is the same one used at `https://api.anthropic.com`: `vault_id` identifies the vault containing the credential, and `credential_id` identifies the credential to update.

The request is still a POST with the header `anthropic-beta: managed-agents-2026-04-01`. Changing the host isn't the only edit, though. The AWS example also signs the request with AWS SigV4 instead of sending a Bearer API key, and it passes an `anthropic-workspace-id` header.